**Some of our devices run an older Claude Desktop on 3P without the combined chats-and-tasks experience. How do I make Chat available, and what happens to old chats if I turn it off later?**

The combined experience is called Unified Claude. Where it is off and `desktopHome` is unset, as in some earlier versions of Claude Desktop on third-party (3P), set `chatTabEnabled` to `true`. The key is off by default.

In that state the app refuses to start or continue a Chat conversation unless `chatTabEnabled` is `true`. Conversations created before an admin turned the key off are included, so users can't continue them. When Unified Claude is on, or `desktopHome` is set to `off`, Claude Desktop ignores `chatTabEnabled`.